With Claude Managed Agents, a refused turn can't be handed to the SDK middleware that retries on other models, so it has to be handled another way. Apps that call the Messages API through the SDK's beta Messages methods do have that option on select models. The option is called client-side fallback, it is currently a beta feature, and it is unavailable outside the Messages API.